Raising, lowering or setting prices on several Etsy listings can be done as a single bulk change, either by percentage or by giving all the listings one fixed price. The seller gets a table of prices before and after the change, and the change goes through approval. The skill for this job is bulk-edit-prices, part of Bulk Edit Listings for Etsy in the Claude marketplace.